**How do I see logs from before my runner pod restarted?**

*My Claude Code self-hosted runner on Kubernetes keeps restarting, and I want the output of the run that died. What's the command?*

For a Deployment named `claude-runner` in the `claude-runners` namespace, run:

```bash
kubectl logs --previous -n claude-runners deploy/claude-runner
```

This reads the last run's output from one pod of the Deployment, not from all of them. If that run was a failed start, meaning the runner couldn't start with its configuration or host, the `[runner:fatal]` or `error:` line is among the last lines of the output. To read another pod's last run, name that pod in place of `deploy/claude-runner`. Claude Code self-hosted environments are in public beta on Team and Enterprise plans.